**Saved last week, missing from the export**

An account manager shows the workspace administrator, Ingrid, the instructions he saved for Claude last week. Ingrid's export of members' saved instructions has no row for him. Months ago, his personal account was subject to the company's domain claim, and he never answered it.

The Claude Compliance API's beta endpoint `GET /v1/compliance/organizations/{org_uuid}/user_preferences`, for Enterprise organizations, withholds text in this case. When a member's personal account was subject to a domain claim and the member either chose to start fresh or did not respond by the claim's deadline, both values are withheld: "Instructions for Claude" and the Cowork "Global instructions". Text saved later is withheld too.

Such a member is treated as having set neither value. He is therefore absent from the default list, and with `include_unset=true` he appears with `null` in both `conversation_preferences` and `cowork_global_instructions`.